When allow and deny rules overlap in Anthropic Sandbox Runtime (srt) on Windows, the outcome depends on the pair. Nothing is granted by an `allowRead` or `allowWrite` at or under a `credentials.files` entry. Only `READ|EXECUTE` comes from an `allowWrite` at or under a `denyWrite` path. A path in `allowRead` inside a `denyRead` directory stays readable, since entries set directly on an object precede inherited ones. This matches srt's ranking on other platforms, and it also governs how a single command's deny ranks against the session's grants when supplied through `customConfig`.